**Q: I figured that going through Microsoft Foundry takes Anthropic out of the data picture for Claude Desktop. Is that so?**

No. With Microsoft Foundry as the provider, Claude Desktop on third-party (3P) mode does send conversation content only to your configured inference endpoint, and it stores that content on the local device. Behind that endpoint, though, Anthropic operates the Claude models and handles conversation data as an independent processor for Microsoft.

This holds under both of Foundry's hosting options for Claude, Hosted on Azure and Hosted on Anthropic, so picking the Azure option does not remove Anthropic's role. Your use of Claude through Microsoft Foundry is also subject to Anthropic's data use terms.